**We sell furniture and have product descriptions, photos and short demo clips. I assumed embeddings were text-only, so do I have to caption all the media first?**

Voyage AI has a model that takes those inputs: `voyage-multimodal-3.5` is its recommended choice for text, images and video. An embedding is a numerical representation used to measure semantic similarity, and Voyage AI's lineup includes general-purpose, multimodal, contextualized and domain-specific models.

A second specialized model may matter if you also index long assembly guides split into chunks (smaller pieces of a document). For retrieval at both the chunk level and the document level, the recommended model is `voyage-context-4`.

Both come from Voyage AI by MongoDB. Anthropic does not provide an embedding model, so an app built on Claude gets its vectors from a provider like this one.